# Handover note: the PHP storefront and the Ruby billing job, ready for Claude tracing

Marek,

You are taking over two apps that call Claude through the Anthropic SDK. We want OpenTelemetry spans, the records of single operations, from both. Neither app uses the OpenTelemetry SDK today.

One point shapes the work. The Anthropic SDK emits its spans inside our application, and sending them to our observability platform is the job of our own OpenTelemetry exporter. We begin with a console exporter, which prints the spans.

For the PHP storefront, the Anthropic SDK goes in together with Guzzle 7, and one more package adds OpenTelemetry:

```bash
composer require "anthropic-ai/sdk" "guzzlehttp/guzzle:^7"
composer require open-telemetry/sdk
```

For the Ruby billing job, I opened the `Gemfile` and found `anthropic` already listed, so it gets an update:

```bash
bundle update anthropic
bundle add opentelemetry-sdk
```

If you set up a Ruby project whose `Gemfile` doesn't list the gem, the first line becomes `bundle add anthropic`.

Watch the spelling, since the package names differ: Composer uses `open-telemetry/sdk`, and Bundler uses `opentelemetry-sdk`.

The data team may ask about their Python and C# tools. Those languages also need just one extra package when the OpenTelemetry SDK isn't in use yet. It is `pip install opentelemetry-sdk` for Python and `dotnet add package OpenTelemetry.Exporter.Console` for C#.

Asha